**Do I have to set up a self-signed certificate just to test the Claude OAuth callback on my laptop?**

No certificate is needed. Claude Platform OAuth (in beta, and it might not suit production use) lets local-development redirect URIs on `localhost`, `127.0.0.1`, or `[::1]` use plain HTTP. You can also register one with an asterisk as the port, and it matches any port:

```text
http://localhost:*/callback
```

Those allowances stop at local development. Any other redirect URI has to use HTTPS, and the `redirect_uri` you send must equal a registered URI exactly. Wildcards and prefix matching aren't supported, and the asterisk port on a local URI is the only exception.